A chat bot that checks marathon results with `claude-opus-5` shuts its browser down after each answer. When a runner asks a follow-up question, the bot reuses the same browser object and crashes, with no error ever shown to Claude.

The bot uses the browser toolset class from the Python SDK (beta; TypeScript has it too). A call made after `close` makes the SDK raise `ToolsetUsageError`. Two other causes produce the same error: a configuration mistake, such as enabling a member the class doesn't implement without overriding `execute`, and misuse of the SDK during a call.

Claude reads nothing in these cases and the run stops. The tool runner doesn't catch `ToolsetUsageError`, and neither does `tool_result` (TypeScript: `toolResult`), so it surfaces in the bot's own calling code. The developer handles it there and stops sending calls to a toolset he has already closed.